`tunnel-connect-$(date +%Y%m%d%H%M)` is the timestamped name given to the new Kubernetes Secret that holds a replacement connect token for a Claude Enterprise MCP tunnel on Helm. It applies when you create the token's Secret yourself. The command prompts for the token, saves it under the key `connect-token`, and `kubectl` prints the resulting name. Replace `mcp-tunnel` if your install has another name.

```bash
(
  printf 'Connect token: '; read -rs TOKEN; echo
  [ -n "$TOKEN" ] && printf %s "$TOKEN" |
    kubectl -n mcp-tunnel create secret generic "tunnel-connect-$(date +%Y%m%d%H%M)" \
      --from-file=connect-token=/dev/stdin
)
```